**If a Claude Code session on my self-hosted runner maxes out its CPU limit, it gets killed like it does with memory, correct?**

No, CPU behaves differently. A container at its CPU limit is throttled by the kernel, and no processes in it are killed, so the sessions slow down and keep going. Killing happens at the memory limit.

For a single session, the suggested start is a request of 2 CPUs with a limit of 4 CPUs, as Kubernetes values or your platform's equivalent. The gap between them lets the session burst above its request during builds. Treat both numbers as adjustable starting values. Claude Code self-hosted environments are in public beta on Team and Enterprise plans.